The diff view in the Code tab of the Claude Desktop app shows the modifications that Claude made to your code, file by file, so you can review them before creating a pull request. To open it, click the line counts, such as `+12 -1`, in the **Changes** card of the session details panel (the cards beside the chat), or select **Changes**. In a cloud session, the diff against the base branch can leave out changes that aren't pushed yet.